**Unsure whether an offering is promptable**

The promptable classification on Claude Platform covers offerings where end customers (your own customers) give Claude open-ended instructions and get open-ended output. If you can't tell whether it fits your offering, contact your Anthropic account team before you go live. Describe three things: what end customers can enter, what they see, and how you enforce the limit. Treat the offering as promptable until you have an answer.